**Q: So once the exit tickets are in, the k12-lesson-differentiation science plan gives a different follow-up depending on how each student did. Do I have that right?**

That's right. The Next Steps block of the science teacher plan in Anthropic's `k12-lesson-differentiation` skill routes exit-ticket results three ways. For "Got it", meaning the exit ticket passes, the plan connects to the forward standard or the upcoming lesson. For "Almost there", it gives a targeted small-group or conferring move and names the specific gap to address. For "Needs re-teaching", it gives a specific reteach strategy, or a Tier 2/3 flag if the gap is persistent. The same three labels are used to sort the exit ticket in the plan's Formative Check.